One-line questions to a genealogy research companion sometimes carry surprisingly large input token counts. The developer sees it when Claude checks several archives online for one answer, and again on short follow-ups such as "and her brother?"

Both patterns follow from how Claude's web search tool is billed. Search results count as input tokens while Claude keeps searching within a turn, and they count as input tokens in later turns of the conversation too. These token costs come on top of the Claude API's $10 USD per 1,000 searches.

Editing old results is no shortcut. To continue the conversation, the app sends the assistant's content blocks back exactly as received, including each result's `encrypted_content`; if that field is missing or modified, the request fails with a 400 validation error. In the Messages API, `max_uses` on the `web_search` tool caps the number of searches.